# How to write a prompt for a Claude for Financial Services Skill

Claude for Financial Services Skills are six specialized tools that give Claude targeted capabilities for financial analysis, research and document creation. They are in research preview and open only to Claude for Financial Services users who sign up on the waitlist. Enterprise customers should contact their account manager for priority access.

1. **State the requirements.** Name the company, the type of analysis and any specific parameters you need, such as the number of peers in a comparables (comps) table.
2. **Add context.** Share the industry, the time period or the metrics that deserve the focus.
3. **Name the skill and the format together.** When the deliverable has to fit a workflow your team already uses, put the skill you want and the required output format in the same prompt. This step applies to deliverables outside these six Skills as well.
4. **Review and refine.** Once Claude has produced the output, you can ask for adjustments or for additional analysis.

A prompt that covers the first three steps:

```
Build a comps analysis for ABC Corp, a software company, with five public
peers. Cover the last two fiscal years and focus on revenue growth. Include
valuation multiples and operating metrics for each peer, and a short write-up
of the peer selection rationale. Please use the comps analysis skill.
```

A follow-up for the fourth step:

```
Swap out the third peer for Company XYZ and update the rationale.
```

Claude selects a Skill automatically when it is relevant to the request, so naming it is not required. An explicit instruction such as the last line of the first prompt guarantees that Claude uses it.